Rule R1, on output structure, is the first of eight rules that the social studies reference of Anthropic's `k12-lesson-differentiation` skill applies to every differentiated lesson. It reads: "1 cohesive teacher-facing differentiation plan + 3 pure student-ready worksheets. NEVER 3 hybrid per-level lesson plans." The teacher plan covers all levels in one document, and the worksheets are for students only.